Kofi wrote a rule that turns off a Claude for Word feature in documents labeled "Final". It held in his first tests, but it had no effect on a file that a designer had saved on a Mac.

His rule is a `deny` statement in `access_policies`, the Claude for M365 configuration key for document-scoped control, and it compares `mip_label_name` to a value. Office for the web, Office for Mac, and SharePoint can save only the sensitivity label's ID in a file, so a `deny` statement that compares the label's name does not block such a file. Kofi rewrites the statement to identify the label with `mip_label_guid`.

A label ID matches that one label and not its sublabels. "Final" has two sublabels in his organization, so he lists the ID of each one he wants covered. The `/claude-for-msft-365-install:access-policies` command documents the key in full.